**Why does every customer of my open-ended Claude chat product have to be eligible for EFS?**

*My company is the one calling Claude. Why would Enterprise Frontier Safeguards eligibility apply to each of my customers?*

An offering where your customers type open-ended instructions and get open-ended output is a promptable offering. In that setup, your customers (end customers) have something close to general API access to Claude, and they are the ones deciding what it gets used for.

For that reason, each end customer has to be eligible for Enterprise Frontier Safeguards (EFS) at the time you first serve them with EFS. Zero data retention (ZDR), where you offer it on certain models, follows the same rule: each end customer of a promptable offering has to be eligible for ZDR when you first serve them with it.